Tomas, an IT technician at a logistics company, got a code from Claude in Slack, jotted it on a sticky note, and was pulled into a 40-minute meeting. When he came back and entered it in the Claude console, he saw "Claim code is invalid, expired, or already used".

The code was a Claude Tag pairing code, which `@Claude connect` issues to link a Slack workspace with a Claude organization. Each one is single-use and lasts 15 minutes. His had expired during the meeting, and a code that had already been used once would produce the same message.

To finish, Tomas sends `@Claude connect` in Slack again and pastes the fresh code into the console right away. Opening the console page before requesting the code makes it easier to stay inside the 15 minutes.